**Q: Do I have to install SoX or some other recorder before Claude Code's `/voice` will pick up my mic? I'm on Linux.**

Not necessarily. Claude Code captures audio for voice dictation with a built-in native module, which exists for macOS, Linux, and Windows. External tools matter only on Linux, and only when that module fails to load.

In that situation, Claude Code falls back to `arecord` (part of ALSA utils) or `rec` (part of SoX). When neither tool is present, running `/voice` prints an install command suited to your package manager. The simplest approach is to run `/voice` first and install something only if it tells you to.